An insurance account specialist spends her mornings opening PDFs that are each laid out differently, pulling out the figures by hand and retyping them into an older system. Newfront, an insurance platform that uses Claude, addresses both halves of that chore with its insurance management platform. According to Anthropic's case study, the platform lets professionals process loss run documents automatically. These are complex insurance documents that arrive in inconsistent PDF formats, and AI extracts structured data from them. The system also eliminates manual data entry by transferring information between modern and legacy platforms, which replaces the toggling between systems and manual copying that brokers have long done.